**I'm new to fund ops and have to check investor statements before they go out. How would the Fund Admin plugin for Claude help with that?**

The relevant skill in the Fund Admin plugin is `nav-tieout`. It ties a limited partner (LP) statement to the fund's NAV pack, where NAV stands for net asset value. The check works by recomputation: the skill recomputes the LP's capital account from the NAV components and flags any line on which the statement doesn't agree. Timing is part of its intended use. The plugin's listing says to use it before LP statements are distributed, which is the stage you describe.